Compliance API session endpoints are what Anthropic recommends for retrieving session content. They are available to Claude Enterprise organizations, work with an existing Compliance Access Key, and are queried over HTTPS. Two alternatives based on OpenTelemetry exist for Cowork and Claude Code: Cowork's OpenTelemetry logging and Claude Code monitoring. With those, data is streamed to the organization's own OTLP (OpenTelemetry protocol) collector.